**`content_scan` after a version stops being allowed**

The `content_scan` object in the Claude Enterprise Plugins API reports the result of a plugin version's content scan. A version whose scan failed can be allowed in claude.ai, and it can later stop being allowed. From that point, the API reports the verdict of the version's newest completed scan. If that version is the one being served and the verdict is `fail` or `unknown`, members no longer get it: the plugin is withheld.